**I ran the same 09:30-to-17:45 UTC window through Claude usage analytics twice, once with no bucket width and once with `1d`, and the totals disagree. Which one is wrong?**

Neither. The beta Usage and Cost Analytics API rounds both ends of a range down, and your two reads were rounded differently. With no `time_bucket_width`, the ends drop to the hour, so the window became 09:00 to 17:00. With a bucket width, the ends drop to a UTC bucket boundary, which for `1d` is midnight UTC.

For a fair comparison, put `starting_at` and `ending_at` on a boundary that neither read moves. When one of the reads uses `1d` buckets, set both ends to UTC midnight.